`auto_raise`, the read-only record of an automatic raise on a Claude Enterprise member's per-user limit in the Anthropic Terraform provider's `anthropic_beta_spend_limit` resource, reacts to writes made before Anthropic reverts the limit. Setting a different amount, through the API or in claude.ai, ends the raise for good: `auto_raise` becomes `null` and the limit is not reverted, even if a later write sets the raised amount again. Setting the same amount leaves the raise in place, and the limit still reverts. A later period's automatic approval can start a new raise on the same limit.